**Q: Someone on my team uploaded documents through the Files API, even though we're a ZDR organization. It worked. What happens to those files?**

They're retained. The Files API (`/v1/files`) is marked "No" for zero data retention (ZDR). Under both Legacy ZDR and Enterprise Frontier Safeguards ZDR (EFS ZDR, in beta), data handled by a "No" feature falls outside your arrangement and follows that feature's documented retention policy. For the Files API, files stay until they're explicitly deleted or reach their configured expiration.

Don't rely on the Claude API to block features marked "No", unless the feature's Details entry in the eligibility table says otherwise. Batch processing has such an entry: under EFS ZDR, the Batch API refuses new batches for some organizations.